Quiet days do not leave gaps in the legacy Claude Enterprise cost report: an interval without data comes back as a bucket whose `results` list is empty. Buckets run from oldest to newest, each covering one `bucket_width` interval that includes its `starting_at` and stops short of its `ending_at`, both RFC 3339 timestamps. The `limit` query parameter caps how many fit on a page. These buckets make up the `data` field of `GET /v1/organizations/analytics/cost_report`, which requires a Claude Enterprise plan and the `read:analytics` scope.